**What permissions does our reviewer need to upload responses to the EFS bucket? We usually encrypt uploads with our team's own KMS key.**

Skip your team's key here. In an Enterprise Frontier Safeguards (EFS) bucket on Claude Platform, responses go under `review-responses/` using the bucket's default encryption. Anthropic cannot read a response that was encrypted under a different KMS key.

For writing, add these grants to the reviewer's own IAM policy:

- `s3:PutObject` on `review-responses/*`.
- `kms:GenerateDataKey` on the key that encrypts the bucket.
- `kms:Decrypt` on that same key.

The bucket, key and roles created by the Terraform setup file stay as they are.